**`org_member_limit_exceeded` error**

`org_member_limit_exceeded` is an error code of the Claude API's Create Invite endpoint, `POST /v1/organizations/invites`. It comes with HTTP status 400 and appears as the value of `error.details.error_code` in the response body. The code means that the organization has reached the member limit that Anthropic set for it. Pending invites count toward the limit, so invitations that nobody has accepted yet are part of the total.